Four uses are set out for one Claude plugin in the plugin marketplace. Earnings Analysis comes first, followed by Initiating Coverage, then Idea Generation, and finally Morning Note. A sample request accompanies every one of them, showing what a user might ask Claude. The plugin whose listing names these four uses is Equity Research, found at claude.com/marketplace/plugins/equity-research.